A successful membership lookup in the Claude API answers with status 200 and a JSON body. In the example body, `user_id` says which user the record is about, `workspace_id` says which Workspace, `workspace_role` gives the user's role there, and `type` labels the object. A body like this is a `WorkspaceMember` object, the return type of Get Workspace Member (`GET /v1/organizations/workspaces/{workspace_id}/members/{user_id}`).